**Claude Opus 4.1, Opus 4.5, Fable 5.2 and Mythos 5.2 prefixes**

Claude Opus 4.1 (`anthropic.claude-opus-4-1-20250805-v1:0`), a deprecated model, takes a single inference profile prefix on Amazon Bedrock: `us`. It has no `global` profile. Claude Opus 4.5 (`anthropic.claude-opus-4-5-20251101-v1:0`), also deprecated, takes `global`, `us` and `eu`, but neither `jp` nor `au`. Claude Fable 5.2 (`anthropic.claude-fable-5-2`) and the limited-availability Claude Mythos 5.2 (`anthropic.claude-mythos-5-2`) take those same three prefixes. Each prefix sets where AWS routes the request.